Both `platforms::aws` and `platforms::google_cloud` expose the Claude Managed Agents (beta) methods in the Anthropic Rust SDK. No other cloud platform client in the crate has them. Calls such as `client.beta().agents().create(...)` and `client.beta().environments().create(...)` are therefore available when `client` is one of these two platform clients and missing when it is any other cloud platform client.